The owner of an independent bookshop wants one announcement about an author evening to reach his customers on Friday. He would like each reader greeted personally, and he wants a line of teaser text to accompany the subject.

In Resend this is a broadcast campaign, and the Resend connector for Claude can create, send, list, get, update and remove broadcasts. It supports scheduling, personalization placeholders and preview text, which match his three wishes. He asks his AI agent in natural language to create the broadcast, compose it with a personalization placeholder in the greeting, add the preview text, and schedule it for Friday. If the author's start time changes, he can ask for the broadcast to be updated. The Resend tools for this work include `create-broadcast`, `compose-broadcast` and `get-broadcast`.